An operations engineer at a freight company wants different alerts for different failures of the agent that reconciles hundreds of shipping manifests. Today every failure pages him with the same text.

The agent runs dynamic workflows in Claude Managed Agents (beta, header `managed-agents-2026-04-01`). When a workflow run can't finish, its `workflow_run.status_ended` event has `result.type: "error"`, and `result.error.type` names the cause:

| Value | Cause |
|---|---|
| `timeout_error` | The run's lifetime passed. |
| `program_error` | The workflow failed. |
| `thread_limit_error` | The run went over its thread limit. |
| `unknown_error` | The server couldn't continue the run, the run exceeded one of the server's further limits on a workflow, or the session terminated on an unrecoverable error. |

He can route one alert per value. The field can gain new values, so an unrecognized one should go to a generic failure alert; `result.type` is still `"error"` in that case.